**My bot displays a short pairing code, and users type it on my website before clicking Sign in with Claude. Safer than a link, right?**

It has the same weakness: a person can forward it. Sign in with Claude (beta) must not be started on a page that identifies a chatbot's or app's user from something forwardable. A code from the chatbot or app is one example, and a token in the page's URL is another. Anyone can start a sign-in, pass it to someone else, and be signed in as that person once they approve.

Moving the start into the bot doesn't help either. If the callback can't reach the device that started the sign-in, as with a chatbot, don't start sign-ins there.